**Actions on `connector_tool` and `connector_scope` grants**

`connector_tool` and `connector_scope` are two resource types in the Claude API's List RBAC Role Permissions response (RBAC, or role-based access control, Roles API; Claude Enterprise organizations only), and each has its own `action` vocabulary. A `connector_tool` grant, which applies to one tool of a connector, carries a tool-access action: `use` or `always_allow`. A `connector_scope` grant carries the scope action `grant`, meaning that the role may receive the named OAuth scope when tokens are minted for the connector.

```json
{
  "action": "always_allow",
  "resource": { "type": "connector_tool", "connector_id": "<connector ID>", "tool_name": "<tool name>" },
  "type": "rbac_role_permission"
}
```